**We've got a bunch of people on our organization's Claude API account. Is there one call that shows me how much each of them is allowed to spend and how much they've used so far?**

There is one. The Claude API has an endpoint called List Effective Spend Limits, which lists every member of the organization with two values: that member's effective spend limit and their period-to-date spend, meaning the amount spent so far in the period. The request is an HTTP GET:

```
GET /v1/organizations/spend_limits/effective
```

Because the limit and the spend are both listed per member, a single endpoint covers both halves of your question. Its documentation sits in the beta organization section of the Claude API reference, under spend limits, on the page titled "Effective".